Platforms fall into two groups by the number of APIs they list for classifier refusals, the declines that Claude's safety classifiers issue. The one-API group holds both hostings of Microsoft Foundry (Anthropic and Azure), both options of Claude Models on Google Cloud (Anthropic managed and Google managed), Amazon Bedrock and Amazon Bedrock (bedrock-runtime), each with just the Messages API. The two-API group holds the Claude API and Claude Platform on AWS, where the extra entry, with the status Beta, is Managed Agents.